Every request from a wedding-planning app comes back with a 403 error. The developer has confirmed that her identity holds the Agent Platform User role (`roles/aiplatform.user`) and that her credentials are set up. The requests ask for `claude-opus-5-6`.

On Claude Models on Google Cloud (Google managed), Claude Opus 5.6 carries a requirement on the Google Cloud project itself. The project must meet one of two conditions:

- Data sharing is turned on.
- Zero data retention is approved for Claude Opus 5.6.

A project that meets neither gets a 403 error on requests to that model, which matches her symptom. The fix is to call from a project that has data sharing turned on or that has the approval. The approval must cover that model specifically.